`data`, `has_more`, `first_id`, and `last_id` are the four top-level fields that the Activity Feed of Anthropic's Compliance API returns. The `data` array lists activities. In the example below, an activity has an ID, a timestamp, two organization identifiers, an `actor` object, a `type`, and chat and project IDs:

```json
{
  "data": [
    {
      "id": "activity_01DeFgHjKmNpQrStUvWxYzAb",
      "created_at": "2026-04-10T08:09:10Z",
      "organization_id": "org_01Wv6QeBcDfGhJkLmNpQrSt8",
      "organization_uuid": "abcdef01-2345-6789-abcd-ef0123456789",
      "actor": {
        "type": "user_actor",
        "email_address": "user@example.com",
        "user_id": "user_01TuVwXyZaBcDeFgH2JkLmN4",
        "ip_address": "192.0.2.34",
        "user_agent": "Mozilla/5.0..."
      },
      "type": "claude_chat_created",
      "claude_chat_id": "claude_chat_01CdEfGhJkMnPqRsTuVwXyZa",
      "claude_project_id": "claude_proj_01KGp4eZNug9ri4kE35RSppq"
    }
  ],
  "has_more": true,
  "first_id": "activity_01DeFgHjKmNpQrStUvWxYzAb",
  "last_id": "activity_01DeFgHjKmNpQrStUvWxYzAb"
}
```